**Q: The agent we added to our team keeps turning in shallow answers, and sometimes it seems to be guessing. What am I missing?**

Check what it can reach. Claude Academy's course "Building Effective Human-Agent Teams" describes three results of leaving an agent without access: its work comes out thin, it guesses, or it makes mistakes. Your symptoms match the first two. The course treats the right tools as something every teammate on a human-agent team needs, and agents count as teammates for this purpose. Compare the job you gave the agent with the tools and access it actually has. If you asked it to report on a project whose materials it cannot open, close that gap.